**Q: Am I right that the ip-legal invention screen warns you up front when public disclosure has put a clock on things?**

Yes, under two conditions. The `invention-intake` skill in Anthropic's claude-for-legal repository tells Claude to flag the output as "time-sensitive" at the top if the screen finds a US disclosure within the past year, or any public disclosure where foreign rights are in scope. Either condition is enough. The skill names both risks in explaining its caution: the one-year US bar runs, and foreign rights are lost at first public disclosure. Public disclosure and bar dates form one of the six screens that it applies to every disclosure.